Every background call in an async tool loop on the Claude Messages API needs to end. Suppose a real test tool launches child processes to run a suite. When the loop stops, its cleanup code has to be able to halt that work, and those child processes are part of it. While the loop is still going, the work also needs a bound on how long it may run. Anthropic's async tool loop tutorial asks for both in a developer's own application: cleanup that can stop the work, and a time limit on slow work.